**Q: I've been using Claude Code for my programming work for a while, and I'm curious about agents that do things other than write software. Am I right that the Claude Agent SDK recipes in claude-cookbooks are meant for someone like me?**

Yes. The Claude Agent SDK recipes in Anthropic's claude-cookbooks repository assume some level of familiarity with Claude Code. Their README describes the ideal reader as someone who has been using Claude Code for coding tasks and would like to apply its agentic power to tasks beyond software engineering. The early recipes show what that looks like: one builds a research agent, and another builds an AI Chief of Staff for a startup CEO.